`unset` is used twice in the terminal that runs a Docker Compose restore of self-hosted Claude Managed Agents, and that same terminal runs every `docker compose` command in the restore.

```bash
unset ANTHROPIC_BASE_URL ANTHROPIC_API_KEY ANTHROPIC_AUTH_TOKEN
unset CMA_SANDBOX_WORKSPACE_KEEP
```

The first line stops Compose from passing those three values to the server, which would use them for model calls. The second line matters because a value for `CMA_SANDBOX_WORKSPACE_KEEP` in the terminal can turn idle cleanup back on.